**How `run_evaluation` drives a tool evaluation**

The Claude Cookbook notebook "Tool evaluation" (published September 10, 2025) measures how well a Claude agent completes tasks with a given set of tools. It is written in Python against the Anthropic SDK and sets the model to `claude-sonnet-4-6`. The entry point is a single function:

```python
def run_evaluation(eval_path: str, tools: list[dict[str, Any]]) -> str:
```

The first argument is the path to an XML evaluation file, which holds task prompts and their expected answers. The second is the list of tool definitions under test. Every task runs against those tools, and the function hands back a formatted report as a string.

Work proceeds in three stages. First, `parse_evaluation_file` reads the XML and produces the list of tasks. Next, a plain loop takes the tasks in order and gathers one result per task:

```python
results = []
for i, task in enumerate(tasks):
    print(f"Processing task {i + 1}/{len(tasks)}")
    results.append(evaluate_single_task(task, tools, i))
```

Each call to `evaluate_single_task` finishes before the next begins. It returns a dictionary that includes `score` (1 for a correct answer, 0 otherwise), `total_duration` and `num_tool_calls`.

The last stage aggregates those fields. Accuracy is the sum of the scores divided by the number of results, multiplied by 100. Durations and tool call counts are averaged over the results, and tool call counts are also summed. These four figures open the report: accuracy, shown as correct/total and as a percentage; average task duration in seconds; average tool calls per task; and total tool calls.